Long study guides from a driving-theory app occasionally end halfway through a paragraph. The developer would like to resend with more room only when that happens. The TypeScript SDK's tool runner (beta), which executes tools and manages the conversation, supports this. A truncated response has the stop reason `max_tokens`. Calling `setMessagesParams()` in the loop marks state as modified, so the cut-off message isn't appended and the same turn is retried with the larger budget.

```typescript
const runner = client.beta.messages.toolRunner({
  model: "claude-opus-5-6",
  max_tokens: 1024,
  max_iterations: 10,
  tools: [roadSignTool],
  messages: [{ role: "user", content: "Write a guide to warning signs." }]
});

const MAX_TOKEN_CEILING = 8192;

for await (const message of runner) {
  if (message.stop_reason === "max_tokens") {
    const current = runner.params.max_tokens;
    if (current >= MAX_TOKEN_CEILING) break;
    const doubled = Math.min(current * 2, MAX_TOKEN_CEILING);
    runner.setMessagesParams((params) => ({ ...params, max_tokens: doubled }));
  }
}
```

The ceiling is your choice; the `break` stops the retries once it is reached.